How a project came to exist affects whether code can label it for cost reporting. If claude.ai made the project for a feature of its own, a request to look up or assign its labels ends in a `404` error, so a bulk labeling run should expect that result for such IDs. The limit belongs to the Admin API project tag endpoints, the beta interface through which eligible Claude Enterprise organizations set tags such as `team` or `cost_code` on claude.ai projects.